Marco maintains eight role policies and has been pasting the full company defaults into each one. Every change now takes eight edits.

In Claude apps gateway managed policies, most of that duplication is unnecessary. The `match: {}` catch-all acts as a base layer, and every other policy inherits any key it leaves unset, so a role entry needs only its differences.

When a role does set a key, the merge depends on the key's type. The allow-lists, `availableModels` and `permissions.allow`, are fully replaced by the specific policy's list, so a role list must name everything that role should have. The record-typed keys `env`, `modelOverrides` and `skillOverrides` shallow-merge: a per-role `env` block overrides the variables it names and inherits the others from the base. Marco strips each role down to what actually differs.